Refusal, harness-or-serving error, timeout and genuine failure are the four failure classes for a Claude app eval, and each failed attempt should be recorded with one. Graded outcomes such as refusals keep the class in `grade` or in the row's `meta`. The label is needed because zeros with different causes require different handling, yet the score column shows them all the same way.